**When a new thread shows up in my multiagent session, how can I tell whether a workflow run owns it? My Go nil check never triggers.**

Read the workflow run ID on `session.thread_created`, the Claude Managed Agents (beta) event announcing that a multiagent thread was created. Its `workflow_run_id` field holds the run's ID when the thread belongs to a workflow run, and it is `null` for every other thread.

In the Go SDK the field is `WorkflowRunID`, and the empty case is the string `""`, so compare against that. Python gives `None`, Ruby gives `nil`, and Java gives `Optional.empty()` on `workflowRunId`. PHP names the field `workflowRunID`, and C# uses `WorkflowRunID`.